An investigator at a health plan faces a large body of Medicaid claims. She suspects that some billing is improper, but her team can only pursue a few leads, and she needs to know which come first and what supports each one.

The fraud-detection skill in the Claude for Healthcare plugin, published in the GitHub repository anthropics/healthcare, is built for this work. It screens a Medicare/Medicaid claims corpus, meaning a collection of claims, for fraud, waste and abuse. Its output is a set of investigation referrals for an SIU (special investigations unit) or program-integrity team. The referrals are ranked, which gives her an order to work in, and fully cited, which gives her the support for each one. The skill arrives with the plugin:

```bash
/plugin marketplace add anthropics/healthcare
/plugin install healthcare@healthcare
```